**Q: We run a Zoom account with several sub accounts. Since `phone_sms:master` says "manage", I assumed posting texts is one of its APIs. Correct?**

Not according to its API list. The Zoom plugin's `classic-scopes.md` reference, in Anthropic's `knowledge-work-plugins` repository, describes this classic OAuth scope as "View and manage all sub accounts' Zoom Phone SMS information". Yet the four APIs associated with it are all Get calls: Get user's SMS sessions, Get account's SMS sessions, Get SMS by message ID, and Get SMS session details. Post SMS message does not appear under `phone_sms:master`. It is the associated API of `phone_sms:write` and `phone_sms:write:admin`.